Imagine MCP servers attached to the Docker network of the Compose project that runs your Claude Enterprise MCP tunnel. A replacement project brought up beside it would get its own network, so this setup fails the network condition of the no-gap method for single-host Docker Compose installs. The remaining option is the deployment with a gap, which recreates the proxy and tunnel client containers together from the deployment directory:

```bash
docker compose stop tunnel-client &&
  docker compose up -d --force-recreate mcp-proxy tunnel-client &&
  sleep 5 && docker compose logs mcp-proxy
```